**Which ID goes where**

Jonas is building an internal admin form at an online retailer. An operator pastes two IDs, and the form takes one workspace off the list held by a telemetry destination, where spans are sent. Operators keep swapping the two fields.

The form calls the Claude API's Remove a Telemetry Destination Workspace endpoint, which has two path parameters, both strings:

- `destination_id` is the ID of the destination and looks like `tdst_...`.
- `workspace_id` is the ID of the workspace to remove and looks like `wrkspc_...`.

The destination comes first in the URL and the workspace comes last:

```
DELETE /v1/organizations/telemetry_destinations/{destination_id}/workspaces/{workspace_id}
```

Because the prefixes differ, Jonas adds a check in his own form: the first field must start with `tdst_` and the second with `wrkspc_` before the request is sent.